Switching the Claude API version that a Python codebase uses comes down to which number changes in the client's version string. If only the minor number of the `anthropic` package goes up, requests stay on the same API version as before. If the major number goes up, requests use the API version that was current when that newer major version was released. A developer who wants a new API version therefore installs a new major version of the Anthropic Python SDK.